# Decision Guide: What to Ask Claude After It Maps a Syllabus

Once Claude has drawn a syllabus as a dependency map in chat, showing which weeks are held in place by prerequisites and which can move, the next request depends on the goal.

| Goal | What to ask Claude for |
|---|---|
| Test a different order | A redraw with one topic moved |
| Give students a schedule | The revised week-by-week syllabus |
| Give students the map | An artifact |
| Repeat the process for another course | A skill |

**Still weighing a change?** Name the move and have Claude redraw the map. Topics that lose a prerequisite light up, so the effect is visible before any commitment. One example: "Redraw the map with Money & Banking in Week 4 instead of Week 8. Show me what downstream topics lose a prereq."

**Order settled?** Claude can write out the schedule week by week, based on the sequence reached in the graph and including chapter mappings. The result is ready for students, and it can be requested as a document.

**Want students to see how topics connect?** Ask Claude to turn the dependency view into an artifact, which is the version of the map meant for passing along. The planning map then serves students as a study map. Whether sharing is possible, and how it works, depends on the Claude plan in use.

**Planning again next semester?** Ask Claude to turn the format into a skill, which lets the same dependency-map format be reused for the next course.